**When Claude seats carry an employee ID instead of an email**

Suppose SCIM provisioning gives Claude a person's employee ID or short name where an email belongs, and their SAML single sign-on login later presents a real email address. Claude compares the strings exactly and finds no match. In Enterprise plans and Console organizations that provision through OneLogin, this pattern commonly traces to two settings that disagree: the SAML attribute statement draws on the Email field, and the SCIM email attribute on the Parameters tab is mapped to Username.